# Worked example: an EU PagerDuty account meets Claude Tag

Marta administers Claude Tag for her company and wants Claude to read on-call schedules and incidents in channels. The company's PagerDuty account is on the EU service region.

She opens PagerDuty to create a key and finds only User Token keys, because she is a non-admin there. A User Token key would work with the connector, but it would inherit her own permissions. Creating a general-access key requires the Admin or Account Owner role, so she asks Jonas, the Account Owner, to generate a general-access read-only key.

With the key in hand, Marta goes to **Organization settings > Claude Tag > Claude's connectors**, clicks **Add**, and selects **PagerDuty**. She enters the key in **Claude's API key**. The **Allowed websites** field shows the preset `api.pagerduty.com`, and since her account is on the EU service region, she uses `api.eu.pagerduty.com` instead.

Her form offers to include the PagerDuty plugin, which tells Claude how to call the API, so she leaves the box selected. Had the offer been missing, she would have added the plugin on the **Skills and plugins** tab. This first PagerDuty credential will be on in every workspace and channel once saved, which is the reach she wants, so she clicks **Connect**.

An engineer then starts a new thread, and it picks up the connector with no extra step. Another engineer is in a thread that began before the setup, so he asks for the service by name:

```text
@Claude use PagerDuty to check the on-call schedule
```